**The `sshConfigs` key in Claude Desktop**

`sshConfigs` is the configuration key that places named SSH connections in the environment picker of each Claude Desktop user, where a person chooses where a Code session runs. An administrator normally adds it to the Claude Desktop configuration that is delivered to devices. One case is different: when users applied the Claude Desktop configuration locally, the key belongs in Claude Code's managed settings rather than in the Claude Desktop configuration.